The tool list of the OnePay integration for Claude extends past account summaries, transactions and credit scores. It contains two tools with `atwork` in their names, `get_atwork_earnings` and `get_atwork_instapay_availability`. It also contains `get_savings_goals`, `get_pay_autosave_enrollment` and `get_rewards_conversion_rates`. All five are among the 20 tools shown on OnePay's page in the Claude marketplace.